Buyers at a restaurant-supply company ask an assistant to compare dozens of vendors online. Short questions finish normally. The broad ones return with no conclusion, no error and none of the app's own functions waiting to be run.

Web search and code execution are server-side tools in the Claude API: they run on Anthropic's infrastructure, inside a sampling loop that the server manages. That loop has an iteration limit. A turn that reaches it comes back with `stop_reason: "pause_turn"`, meaning the work is unfinished and can be continued.

The client continues it with another request. Append the paused response to `messages` as a new assistant message, unchanged, add no extra user message, and send the request again; the server resumes where it left off. If a response has included a `container`, pass the last `container.id` as well. Cap the number of resumes to prevent an infinite loop.